Before every panel she organizes, a conference coordinator opens four browser tabs for each speaker: a professional profile, the employer's website, recent press coverage and any public code. She copies the relevant lines into a document by hand and wonders whether an agent could cover the same ground.

The Resume Generator demo for the Claude Agent SDK, found in the anthropics/claude-agent-sdk-demos repository, researches a person using web search across those kinds of places: LinkedIn, company pages, news and GitHub. It runs that research with `WebSearch`, gathers the person's current role, past experience, education and skills, and turns the findings into a 1-page `.docx` resume. After running `npm install`, she starts it for a speaker with `npm start "Person Name"`, putting the speaker's name between the quotes.